Two colleagues at a logistics firm use the Claude Code VS Code extension on the same route-planning service. Hana complains that she keeps stopping her own work to answer approval prompts. Dele wants to see file edits and shell commands before they happen. Each needs a different permission mode, the setting that controls when Claude asks for approval.

**Auto** suits Hana: a second model reviews most actions instead of asking her. The review covers most actions, not all of them. **Manual** suits Dele: Claude asks his permission before file edits and before most shell commands, and a proposed edit to a text file opens as a diff in the editor.

Both switch the same way. They click the current mode's name at the bottom of the prompt box in the chat panel and select **Auto** or **Manual**.